**Q: I thought `anthropic-beta` was always an optional extra. Can I leave it off when I hit `/v1/sessions` or `/v1/tunnels` directly?**

No. Certain Claude beta APIs are scoped to particular endpoints, and those require their own beta header value on every request:

- Claude Managed Agents endpoints `/v1/agents`, `/v1/sessions` and `/v1/environments` need `managed-agents-2026-04-01`.
- The MCP tunnels endpoint `/v1/tunnels` needs `mcp-tunnels-2026-06-22`.
- `/v1/memory_stores` and its sub-resources need `agent-memory-2026-07-22`.

A raw request to `/v1/tunnels`, for example, carries:

```http
anthropic-beta: mcp-tunnels-2026-06-22
```

On memory store endpoints, send only `agent-memory-2026-07-22`, since adding `managed-agents-2026-04-01` returns a `400` error. Claude Managed Agents for Amazon Bedrock is the exception: its memory store endpoints take `managed-agents-2026-04-01` instead. The SDK's `client.beta` namespace adds these headers automatically.